Members who hold the `managed` role cannot be signed out by every API key or token on the Claude platform. When the credential behind `POST /v1/organizations/users/{user_id}/sign_out` is not one that can, the beta organization Users API responds with HTTP status 403 and a message stating which keys and tokens are able to. The code is `cannot_sign_out_managed_member`.